Two colleagues at the same analytics startup have offered to vouch for Hana, who has contributed to the Model Context Protocol (MCP) for several months and wants GitHub organization membership. Both colleagues are established Members of the project, so she assumes their backing settles the matter.

It doesn't. Under SEP-2148, the MCP Contributor Ladder (a Final process proposal created 2026-01-15), a candidate for Member, the role for established and active contributors, needs sponsorship in one of two forms. The first is two existing Members or Maintainers from different organizations. The second is a single Core Maintainer or Lead Maintainer, the project's two most senior roles.

Because Hana's two supporters share an employer, they don't satisfy the first form together. She can keep one of them and find a second Member or Maintainer from another organization, or she can ask one Core Maintainer or Lead Maintainer to sponsor her alone.